Data that Anthropic cannot get back is the result of deleting the AWS KMS key that protects a workspace on Claude Platform on AWS. The key lives in your own AWS account, and if it is deleted there, Anthropic can't restore whatever that key was protecting. This risk belongs to customer-managed encryption keys (CMEK), the feature in which you create the KMS key and attach it permanently to a workspace.